**Q: I updated Claude Desktop yesterday, then renamed a folder I connected months ago. No prompt. My colleague on Windows doesn't get one either. Bug?**

Both results can be expected. What counts is the version of Claude Desktop that you last connected the folder with. If that version didn't have the prompt for keeping a renamed or moved folder connected, you won't be asked, even though you've updated since.

Your colleague's case is about the platform: Claude Desktop doesn't offer the prompt on Windows, Linux, or macOS 13 or earlier. It needs macOS 14 or later.

Each of you can restore Claude's access by connecting the folder to the session from its new location.